`claude_meetings_auto_join_default_enabled` is an update type in the Claude Compliance API. It records that an organization changed the setting for whether Auto-join in Claude Meetings is preselected and offered to members who have not chosen. The update is part of the `updates` array on a `ClaudeOrganizationSettingsUpdated` activity returned by `GET /v1/compliance/activities`, with optional `current_value` and `previous_value` fields that are each a boolean or null.

```json
{
  "type": "claude_meetings_auto_join_default_enabled",
  "current_value": false,
  "previous_value": true
}
```